A consultant supports four clients who each reach Claude through a different platform. He has been keeping four unrelated cleanup scripts for removing uploaded files, and he wonders how much of them could be shared.

The Delete File endpoint has curl examples for the direct Claude API, Claude Platform on AWS, Google Cloud (Anthropic managed) and Microsoft Foundry. All four share `-X DELETE`, a URL that ends in `/v1/files/$FILE_ID`, and the header `anthropic-version: 2026-10-21`. The base URL and the authentication change:

- Direct API: `api.anthropic.com`, with the API key as a bearer token.
- Claude Platform on AWS: `aws-external-anthropic.$AWS_REGION.api.aws`, with AWS SigV4 signing and an `anthropic-workspace-id` header.
- Google Cloud (Anthropic managed): `claude.googleapis.com`, with project and workspace in the path and a gcloud access token.
- Microsoft Foundry: `$ANTHROPIC_FOUNDRY_RESOURCE.services.ai.azure.com/anthropic`, with an `api-key` header.

He writes one script and makes those two parts configurable.